**Which user and group spending caps should I go through before our Standard and Premium seats convert to Claude Enterprise seats, and where are they?**

Open Organization settings → Usage and look under Spend limits by user. Raise any limit that is too small for that person's full usage, since individual limits count all usage once users are on usage-based seats. In the same sitting, go through your group spend limits. They stay in place as well and likewise apply to all usage after the migration. Finally, if you have set a spend limit for the usage-based seat type itself, check that value too. All of this should be done before the migration date.